An advertiser who wants Claude to audit a TikTok Ads account, find wasted spend, check the pixel and Events API, spot creative fatigue, build a campaign or recap results can get all six jobs from a single package. Each job is a separate skill, and the six ship together in one Claude marketplace plugin called TikTok Ads Skills by PaidSync.ai.